**Worked example: an admin's first use of Smart Reports MCP**

Suppose an admin at an eligible Claude Enterprise organization reads Anthropic's changelog announcement, dated Dec 17, 2026, that Smart Reports MCP is available in beta. She wants to ask Claude in a regular chat how her organization uses Claude, and then compare the answers with data from her own CRM connector. Smart Reports MCP supports both of those things.

Her role is not an obstacle. Admins are among those who can use the feature, along with Owners and custom roles with Analytics access.

The feature is off by default, however, and in this example nobody has enabled it yet. The first move belongs to an Owner, so she asks one. The Owner goes to Organization settings > Organization > Capabilities > Analytics and turns Smart Reports MCP on.

That completes only the first of two steps. The admin next opens her own Settings > Capabilities and turns it on there. A colleague in a custom role with Analytics access also wants to use it, and he has to do the same under his own Settings > Capabilities, since each person who wants the feature turns it on individually.

That afternoon, the organization's usage data has not appeared. This fits what Anthropic's announcement says: the data can take a few days to show after Smart Reports MCP is turned on. Once it shows, she can ask her usage questions in a chat and set Claude's answers beside her CRM data.